Sending `thinking-token-count-2026-05-13` as a beta header on a streaming Claude API request puts an extra field, `estimated_tokens`, in the `thinking_delta` events that stream Claude's thinking. The field sits in the `delta` object of a `content_block_delta` event, next to `type` and `thinking`. It holds an approximate count of reasoning tokens, and the feature is in beta.

```sse
event: content_block_delta
data: {"type":"content_block_delta","index":0,"delta":{"type":"thinking_delta","thinking":"","estimated_tokens":150}}
```